`room:write:admin`, a Zoom classic OAuth scope listed in the Zoom plugin's oauth skill in anthropics/knowledge-work-plugins, covers locations, device profiles and tags for Zoom Rooms. For locations it allows adding and deleting them, updating location settings, profile and structure, changing a Zoom Room's location, and changing the assigned parent location. Device profiles can be created, fetched, updated and deleted. Zoom Rooms tags can be created, edited and deleted, assigned to a single room or by location ID, and un-assigned from a room.